Dmitri runs the monitoring stack at a software company and already watches every internal system from one observability platform. Employees are about to start delegating tasks to Claude, and he wants those sessions to show up there as events happen. A usage report that arrives the next day will not cover that.

An OTEL (OpenTelemetry) endpoint fits this need. In an enterprise rollout of Claude Cowork, the administrator sets up an OTEL endpoint that exports Cowork session data to the organization's SIEM (security information and event management system) or observability platform. It provides real-time, event-level telemetry for Cowork sessions, whereas the admin dashboard in claude.ai refreshes daily.

One caution applies: organizations running a parent-child setup should test the export in a sandbox first. Dmitri's company runs parent-child, so he tests there, then confirms that his OTEL dashboards are receiving data before the pilot group gets access.